**Which events should my "is anything pending?" check look at on a self-hosted session? I've been counting every `agent.tool_use`.**

Counting all of them is too broad. On a `requires_action` idle in a self-hosted Claude Managed Agents session, these unanswered calls count as pending:

- an `agent.tool_use` with `evaluated_permission === 'ask'`
- an `agent.mcp_tool_use` with `evaluated_permission === 'ask'`
- an `agent.custom_tool_use`

The value `ask` means the call needs your allow or deny decision. An `agent.tool_use` that wasn't evaluated as `ask` isn't waiting for your confirmation, so counting it could hide a real problem. When none of the three is outstanding, the worker failed its claimed work item, and your client should report that failure instead of hitting `continue` forever.